A solar panel installer labels its Claude projects by regional crew, and its sync script handles every failure the same way: sleep ten seconds, then try again. On busy days the script keeps failing after each sleep, and the developer wonders how long it should really wait.

The labels are project tags, a beta feature managed through the Admin API, and the correct retry depends on the status code. A `429` response carries a `retry-after` header that gives a number of seconds. The script should read that number, wait that long, and then repeat the request, which removes the guessed delay. A `503` error has a simpler rule: send the request again. If the failed call was a `POST`, its change might already be in place, and repeating it leaves the same result.